Getting removed content restored after a DMCA takedown depends on a 10–14 business day window: if the sender sues within it the material stays down, and if not it comes back. Opening that window means swearing under penalty of perjury and consenting to federal court jurisdiction. It suits a recipient who believes in good faith that the removal was a mistake or misidentification, as often applies with licensed use, fair use, or a sender who lacks ownership. This §512(g)(3) counter-notice is Option B in the respond mode of the takedown skill in Anthropic's claude-for-legal ip-legal plugin, drafted through `/ip-legal:takedown --counter`.